A first-run setup that sat on `Checking connectivity...` indefinitely and eventually failed, on a machine whose proxy URL began with `https://` and passed API requests fine, matches the behavior of Claude Code releases before v2.1.222. In those releases, the pre-sign-in reachability check had its own proxy transport and no time limit. From v2.1.222, the check shares the proxy configuration of API requests and allows each probe 10 seconds.